**How to start a Google Drive cleanup with Claude in Chrome**

These steps apply to Claude in Chrome, the browser extension that every paid subscriber can use.

1. Install the extension, open Google Drive in Chrome and log in. Claude works through your existing login, so the login has to come first. You do not need an API key or an integration.
2. Decide who designs the structure. You can describe the organization that you want, or you can let Claude work one out from the files that it finds.
3. Note your constraints. If certain folders must stay as they are, or if you prefer a naming convention, say so in the prompt.
4. Choose the scope. For a very large Drive, begin with one part, such as a single folder, your Downloads, or files from the past year. Expand to the whole Drive after you have seen how Claude organizes.
5. Send a prompt that covers where to look, how to group, and when to stop for review:

```text
I need to organize my Google Drive by reviewing all files and creating a logical folder structure.

What to do:
- Scan through my Drive including Downloads, Shared with me, and the root level
- Create appropriately named folders based on what you find (e.g., by project, file type, or year)
- Move files into the folders you create
- Flag anything you're unsure about or think I should delete

Before moving files: Show me your proposed folder structure and any files you're uncertain about. I'll review before you finalize.
```

The final instruction gives you a checkpoint, since it tells Claude to present its plan and its uncertain files before anything moves.